`refusal` is the stop reason on a Claude Message Batch result when a safety classifier declined that request. A Message Batch is a set of Messages API requests run asynchronously, and the declined request still carries the result type `succeeded`. The type field therefore cannot separate answered requests from refused ones, and the stop reason has to be read too. In the Anthropic Python SDK, where `result` is one entry's result, the test is:

```python
result.type == "succeeded" and result.message.stop_reason == "refusal"
```